**Listing operation logs in Zoom Contact Center**

A developer who wants Zoom Contact Center operation logs will not find them under `/contact_center/analytics/`, even though the rest of the Reports V2 (CX Analytics) tag uses that prefix. One endpoint out of the tag's 11 lives under `/contact_center/reports/`, and it is the one for operation logs. The partner-built Zoom plugin in the anthropics/knowledge-work-plugins repository records the request as `GET /contact_center/reports/operation_logs`, with the operation ID `listOperationLogs`.